**Q: I came across a file called `data/skills/sql-queries/SKILL.md`. What is it, and what does it belong to?**

That file defines the sql-queries skill, part of the Data Analyst plugin in Anthropic's GitHub repository anthropics/knowledge-work-plugins. The plugin is designed primarily for Cowork, Anthropic's agentic desktop application, and it also works in Claude Code. The skill guides Claude in writing SQL that is correct, performant and readable across the major data warehouse dialects, such as Snowflake, BigQuery, Databricks and PostgreSQL. Its front matter gives its name and marks it as not user-invocable:

```yaml
name: sql-queries
user-invocable: false
```